**Q: I'm writing types for the `citations` array on text blocks in the Claude Messages API. What variants do I need?**

There are five, distinguished by `type`, and each one has `cited_text`:

- `char_location`: `start_char_index` and `end_char_index`.
- `page_location`: `start_page_number` (minimum 1) and `end_page_number`.
- `content_block_location`: `start_block_index` and `end_block_index`.
- `web_search_result_location`: `encrypted_index`, `title` and `url`.
- `search_result_location`: `search_result_index`, `source`, `title`, `start_block_index` and `end_block_index`.

The first three variants also carry `document_index` and `document_title`. A page citation looks like this:

```json
{
  "type": "page_location",
  "cited_text": "Revenue grew in spring.",
  "document_index": 0,
  "document_title": "Annual report",
  "start_page_number": 1,
  "end_page_number": 2
}
```

The `citations` field itself is optional on a text block and may be `null`.